Running one stored agent on a different model does not require cloning it for each user or publishing another version. In the road trip planner quickstart for Claude Managed Agents, the choice made in the model picker becomes a `model` override attached at session creation. The override is added to the `agent_with_overrides` selector, which the route file `src/app/api/session/route.ts` applies to all sessions the app creates.